Trimming an agent's built-in tools can start from either end in the Claude Managed Agents beta. A developer can begin with all tools on and subtract, marking the unwanted ones `enabled: false` in `configs`. The alternative is to begin with all tools off and add back the needed ones with `enabled: true`, which requires setting `default_config.enabled` to `false`. This entry takes the additive route for an agent limited to finding files and text:

```json
{
  "type": "agent_toolset_20260401",
  "default_config": { "enabled": false },
  "configs": [
    { "name": "glob", "enabled": true },
    { "name": "grep", "enabled": true }
  ]
}
```